**Design note: the two email fields in Claude's Google Workspace SAML app**

When Claude uses Google Workspace for single sign-on (SSO), the custom SAML app in Google Admin has two fields drawn from a user's email. One is Name ID, under Service provider details. The other is the app attribute `email`, under Attribute mapping.

*Standard setup.* Both fields come from the primary address. Name ID is Basic Information > Primary email, and the Google Directory attribute Primary email maps to `email`.

*Why a domain change matters.* The address that Google sends in `email` selects the Claude account, and an existing account's address is fixed. While the field follows the primary address, changing that address sends the user to a new, empty account.

*Setup for a domain change.* Organizations without Google directory sync can detach both fields from the primary address. The admin points the source of `email` and the Name ID at a custom user attribute that holds the address on each person's Claude account. Switching one field is not enough, as both values need to stay constant for each user when the primary email changes. The two settings remain in place after the move.

*Where this design does not apply.* Google directory sync (SCIM), available on Enterprise plans and eligible Console organizations, always sends the primary email, and SAML and SCIM both have to use `primaryEmail`. Those organizations keep the old domain as primary for Claude users and add the new domain as an alias.

*A lasting consequence.* Claude accounts keep their old addresses, so account emails, data export codes among them, continue to go there. Old addresses should remain as aliases in Google Workspace.